**Timeline: selected additions and one removal in Claude Code, 2.1.221 through 2.1.223**

Claude Code is Anthropic's agentic coding tool for the terminal, IDEs and GitHub. The entries below follow three consecutive versions in release order.

**2.1.221**
- VS Code users received Focus view. This chat-menu toggle tucks tool activity behind a per-turn summary that can be expanded, while a live indicator shows which tool is running. The shortcut is `Ctrl+Alt+F`, and the command is named "Claude Code: Toggle Focus view".
- The `claude-api` skill added `prompt-audit`, a subcommand that checks prompts and tool descriptions for patterns written with older models in mind.
- Tool search returned on Google Vertex AI. The re-enablement applies to Claude 4.5-generation models and newer ones.

**2.1.222**
- The ultraplan feature was removed.
- The handling of skills flagged `disable-model-invocation` was refined. When Claude attempts to invoke such a skill, it is refused, and the refusal now directs Claude to ask the user to run the skill. It is told to do that instead of reproducing the skill's workflow itself.

**2.1.223**
- Cloud sessions began showing a `/teleport` hint that explains how to carry on with the session locally. The command it points to takes the session's identifier:

```bash
claude --teleport <session id>
```